**Code review: browser toolset driver (Anthropic TypeScript SDK, beta)**

The pull request adds a subclass of `BetaAbstractBrowserToolset20260801`, the base class for `browser_toolset_20260801` drivers. An excerpt follows, where `backend` is the object that reaches the browser and `tabs()` lists its tabs.

```ts
super({ ...options, browserState: () => ({ tabs: tabs(), state_changes: backend.drainChanges() }) });

// ...
screenshot = async (ctx: BetaToolsetCallContext, input: Beta.BetaBrowserScreenshotInput) => {
  return { data: await this.backend.pngBase64(input.tab_id) };
};

override async close() {
  await this.backend.close();
  await super.close();
}
```

**Approved: the `super` call.** It spreads the caller's options and adds `browserState`, which reports `tabs` and `state_changes`. Please confirm that `tabs()` produces `{ tab_id, title, url, active }` for each tab.

**Must fix: `screenshot` is an arrow-function field.** A member written as a field compiles, but the SDK does not detect it. It is sent to the API as `enabled: false`, exactly as if it had never been overridden. Use a method:

```ts
protected override async screenshot(ctx: BetaToolsetCallContext, input: Beta.BetaBrowserScreenshotInput) {
  return { data: await this.backend.pngBase64(input.tab_id) };
}
```

**Must fix: the order in `close()`.** `await super.close()` belongs on the first line, since it waits for any calls still in flight. Close the backend after it returns.

**For the follow-up members.** When you add keyboard entry, the `type` member is implemented by a method called `type_`, with a trailing underscore. If one member needs another member's behavior, invoke that method directly on the instance. Going through `run` or `toolResult` from inside a member makes the call wait on itself. Members that this backend cannot support can simply be left without an override.